**Q: There's a grey bar across the top of a hillclimb report that a colleague sent me. What feeds it, and can it tell me which data the report came from?**

That bar displays provenance from the optional `source` object in the hillclimb v2 `state.json`, the file from which `report.html` is rendered. Its shape is:

```ts
source?: {
  path:         string,
  n_files:      number,
  content_sha:  string,
  generated_at: string,
}
```

`path` is the relative path of the data directory, and `n_files` is the file count. `content_sha` is a sha256 computed over sorted (relpath, file-sha) pairs, meaning each file's relative path together with its hash. `generated_at` is an ISO 8601 timestamp. When a state has no `source` object, the renderer hides the bar.